`output_config.effort` can be raised when capturing Claude API conversations specifically to test a harness (the code that builds requests) for preserved-thinking breaks. The aim is assistant turns that hold thinking blocks, which the check verifies against earlier context. On Claude Fable 5.2, use `"max"`. Driving the conversations with tasks that need reasoning is the alternative. Leave everything else as production sends it.

```json
"output_config": {"effort": "max"}
```